An admin who wants to stop Claude Code from running `sudo` or `curl`, or from reading an `.env` file or a secrets folder, can write deny rules in Claude Enterprise managed settings. Commands are blocked with patterns like `Bash(sudo:*)` and `Bash(curl:*)`. Files are protected with patterns like `Read(.env)` and `Read(./secrets/**)`. Organizations on Claude Console/API lack a native UI for this and instead deliver such settings to developer machines with tools like Jamf, Intune, Ansible or Puppet.